**Q: How sensitive is the traffic between the egress gateway and the self-hosted Claude Managed Agents server? Trying to decide how much to lock it down.**

Treat it as highly sensitive. The egress gateway is an optional proxy that sits between your sandboxes and the internet, and the server listens for it on a dedicated port, by default 8410 on every interface. That listener speaks plain HTTP, and its answers contain stored credential values. It's off until you turn it on, and it asks for the gateway's key. With the Compose stack or the server Helm chart, only the gateway is allowed to reach it. Running the server by any other method means you have to set up that gateway-only restriction yourself.